**Prompt caching has an unqualified "Yes"**

Prompt caching on Claude's `/v1/messages` endpoint is fully eligible for HIPAA readiness and for zero data retention (Legacy ZDR and Enterprise Frontier Safeguards ZDR, in beta). It doesn't store your prompts or Claude's outputs. What it does hold, KV cache representations and cryptographic hashes, stays in memory for the cache's time to live (TTL) and is promptly deleted after expiry. For a Covered Model, which requires 30-day retention by default, the Legacy ZDR rating holds only if your organization qualifies to use that model under Legacy ZDR.